**Q: I'm going through the tools in the nCino Mortgage LO MCP plugin for Claude. It looks like loans and loan applications are handled by separate but matching sets of tools. Have I got that right?**

You have. nCino Mortgage LO MCP, which lets loan officers manage their nCino Mortgage pipeline from Claude, lists four tools for loans and four for loan applications. Both sets use the same verbs: create, get, list and update.

The loan tools are:

- `ncino_mortgage_create_loan`
- `ncino_mortgage_get_loan`
- `ncino_mortgage_list_loans`
- `ncino_mortgage_update_loan`

The loan application tools are:

- `ncino_mortgage_create_loan_application`
- `ncino_mortgage_get_loan_application`
- `ncino_mortgage_list_loan_applications`
- `ncino_mortgage_update_loan_application`

In each set, the list tool has a plural name and the other three have singular names.